Engineers who believe their codebase is too old or too regulated for Claude can begin with a small scope: "one real bottleneck." Claude gets the relevant context and is asked to "map the system, propose changes and write tests," after which engineers "review, approve and own the result." This advice comes from Yoni Assia, etoro's founder and CEO, in Anthropic's customer case study on how etoro rebuilt its apps, agents and brand with Claude.